The Claude apps gateway keeps quiet streams alive differently depending on the upstream, the model provider it forwards to. With `provider: anthropic`, it passes through the pings that the Anthropic API sends itself. With every other upstream, it writes its own server-sent events (SSE) `ping` after a stream has been silent for about 15 seconds. Gateways older than v2.1.229 send nothing during quiet periods on those other upstreams, so they need to be updated or the timeout needs to be raised.